# Tool runner or your own loop for computer actions?

The Anthropic Python SDK offers two ways, both under `client.beta.messages`, to drive a `computer_toolset_20260801` driver. Below, `desktop` is an instance of your `BetaAbstractComputerToolset20260801` subclass, called `MyDesktop` here.

| Question | `tool_runner()` | `create()` |
|---|---|---|
| Where does the driver go? | `tools=[desktop]` | `tools=[desktop]` |
| Who answers computer `tool_use` blocks? | The runner | You, with `desktop.tool_result(tool_use)` |
| Who stops after a failed or refused action? | The runner | Your loop |
| Who closes the desktop? | You | You |

**Choose the tool runner** to have the sequencing handled for you. It executes a turn's computer actions in order and stops at the first failure or refusal, while the turn's other tools still run.

```py
with MyDesktop(backend, confirm=confirm) as desktop:  # confirm: your approval function
    runner = Anthropic().beta.messages.tool_runner(
        model="claude-sonnet-5-6",
        max_tokens=1024,
        tools=[desktop],
        messages=[{"role": "user", "content": "Open the calculator and compute 17 * 23."}],
    )
    for message in runner:
        print(message)
```

The `with` block matters, since the runner leaves the desktop open.

**Choose `client.beta.messages.create()`** when you want to handle each reply yourself. You then take on three duties:

1. Select the `tool_use` blocks whose `toolset_name` equals `desktop.toolset_name`.
2. Answer each through `desktop.tool_result(tool_use)`. A refusal or failure comes back as an `is_error` result, after which the turn's later computer actions must not run.
3. Give every skipped action a result anyway, built by hand as a `BetaToolResultBlockParam` without calling `tool_result()`:

```py
{
    "type": "tool_result", "tool_use_id": use.id, "toolset_name": use.toolset_name, "is_error": True,
    "content": "Not executed: an earlier computer action in this turn failed.",
}
```